**How the Claude Code SDK became the Claude Agent SDK: a timeline**

**Origin.** Anthropic originally built Claude Code, an agentic coding solution, to support the productivity of its own developers.

**The founding principle.** The key design principle behind Claude Code is that Claude needs the same tools programmers use every day. It has to find the appropriate files in a codebase, write and edit files, lint the code, run it and debug it, sometimes repeating these actions until the code succeeds. Anthropic found that access to the user's computer through the terminal gave Claude what it needed to write code the way programmers do.

**The months before September 29, 2025.** Claude Code spread beyond programming. Anthropic reported that it had been using Claude Code for deep research, video creation and note-taking, among other non-coding applications, and that it had begun to power almost all of the company's major agent loops. Anthropic traced this to the computer access itself: with tools to run bash commands and to edit, create and search files, Claude in Claude Code could read CSV files, search the web, build visualizations and interpret metrics.

**September 29, 2025.** In the article "Building agents with the Claude Agent SDK," Anthropic announced that it was renaming the Claude Code SDK to the Claude Agent SDK. The SDK is the agent harness that powers Claude Code, and Anthropic's reason for the new name was that this harness can power many other types of agents too. The article stated a key design principle for the renamed SDK: give agents a computer, so that they can work like humans do.